Someone who already has the SDK installed for Claude in Amazon Bedrock (`bedrock-mantle`) can gain access to managed agents by upgrading it with a package manager; a new user installs the latest version of those same packages. Two things from the existing integration cannot be reused as they are. Its model IDs don't work for agents, and its client is the wrong one for these calls. The packages include a different client for Claude Managed Agents on Amazon Bedrock, which is in beta; in Python that client is `AnthropicBedrock`.